**We let GKE auto-upgrade everything. Does that matter for our self-hosted Claude Managed Agents sandboxes, or can I ignore it?**

It can matter. On Google Kubernetes Engine (GKE), the sandbox pods depend on the Agent Sandbox add-on, and GKE's automatic upgrades replace that add-on's `v1alpha1` API with `v1beta1`. Your sandboxes have to move to the new API as well. Migration is required if `v1alpha1` is still in use in either of two places: the cluster itself, or any install of the sandbox Helm chart. Check both, looking at the stored versions of the cluster's sandbox resource definitions and at the API version of the `SandboxTemplate` object in each environment's Helm manifest.